**Running MCP tunnels with Docker Compose. What's the exact syntax for calling the setup helper?**

The pattern is `docker compose run --rm setup <subcommand>`. The helper is a binary named `setup`, and it's packaged inside the `mcp-proxy` image. Substitute `init` or `renew-cert` for the subcommand and append any flags. Reissuing the server certificate, for instance, starts with `docker compose run --rm setup renew-cert`. Because Compose runs outside a Kubernetes pod, an output destination is required, so a complete call looks like this:

```bash
docker compose run --rm setup renew-cert --output=dir:/path
```

Swap `dir:/path` for the directory you use. This applies to MCP tunnels on Claude Platform, which are in research preview and need an access request.